`authorization_response_iss_parameter_supported` is an authorization server metadata field that announces the server sends the `iss` (issuer) parameter in its authorization responses:

```
authorization_response_iss_parameter_supported: true
```

Under SEP-2468, the Model Context Protocol (MCP) proposal created 2026-03-25, this setting has a consequence for host applications. When the server advertises it and the host's callback handling does not yet pass `iss` to the MCP SDK, the authorization flows are rejected. Rejection continues until the host extracts `iss` from the redirect URI alongside `code`.